**The `org_` prefix and the ID used for CMEK**

`org_` is a prefix that gets dropped from the Anthropic organization ID when setting up customer-managed encryption keys (CMEK) with Google Cloud KMS; only the UUID is used. The person who creates the Cloud KMS key must have this value. In the Claude Console, it appears on the Organization page in settings (`https://platform.claude.com/settings/organization`). In claude.ai, it appears on the **Organization and access** page under **Organization settings**.